To find out whether an old encryption key is still in use, an engineer at a grocery delivery service disables it, sends a few test requests to the substitution-suggestion bot on Claude Platform, and sees them all succeed. He marks the key as unused and goes to lunch.

The test was too short. The key is the workspace's customer-managed key, an encryption key that the company controls, and it has already taken effect. On Claude Platform, when such a key is revoked or disabled after it has taken effect, requests can keep succeeding for up to an hour. After that, requests to the workspace fail.

Successful responses in the minutes after disabling therefore don't show that the key is unneeded. The same delay helps in diagnosing an outage: when a workspace's requests start failing, look for key changes made in the hour before.